Certificate renewal changes the thumbprint, the value that identifies one exact certificate, and that makes a certificate-specific allow rule fragile. Admins whose security software allows Windows apps by signature avoid the problem by allowing the publisher. For the Windows version of the Claude Science desktop app, the publisher to allow is Anthropic, PBC. That standalone app is now closed, with access having ended on December 16, 2026, and on January 8, 2027 for Enterprise.